**Checklist: conditions attached to four Claude Code environment variables**

Some Claude Code variables depend on a mode, a version, or another piece of configuration. Check the condition before setting each of these.

- [ ] **`CCR_FORCE_BUNDLE=1`: is feature-flag fetching on?** The variable forces `claude --cloud` to bundle and upload your local repository, and it requires feature-flag fetching.

- [ ] **`CLAUDE_AGENT_SDK_DISABLE_BUILTIN_AGENTS=1`: are you running with `-p`?** Only non-interactive mode honors it. There it turns off all built-in subagent types, including Explore and Plan, which helps SDK users who want a blank slate. Expect one consequence: `general-purpose` disappears too. Claude Code normally runs that subagent when an Agent tool call omits `subagent_type`, so the call fails with `subagent_type is required`.

- [ ] **`BASH_DEFAULT_BACKGROUND_TIMEOUT_MS`: do version, value and run type all qualify?** It requires Claude Code v2.1.336 or later. The value must be above `1800000` milliseconds to raise the 30-minute default time limit for background commands in unattended sessions, and it is capped at the background maximum, which is 2 hours by default. A `-p` run whose prompt you pass as text ignores it. Foreground timeouts don't change.

- [ ] **`ANTHROPIC_WORKSPACE_ID`: how many workspaces does your federation rule cover?** This is the workspace ID for workload identity federation. Set it when the rule is scoped to more than one workspace, so that the token exchange knows which one to target.

To confirm that a shell variable is set, print it in the same shell, for example `echo $ANTHROPIC_WORKSPACE_ID` on macOS, Linux or WSL.